**Q: I want fewer round trips when listing Drive files. I assume `pageSize=500` will give me 500 files per page?**

It won't, according to the Google Drive API v3 reference in the google-drive-api skill (anthropics/claude-tag-plugins). That reference puts the limit for `pageSize` on `GET /files` at 100 and says larger values are clamped. `GET /files` is the endpoint for listing and searching, and besides `pageSize` it accepts `q`, `fields`, `orderBy`, `pageToken`, `corpora`, `driveId`, `includeItemsFromAllDrives`, `supportsAllDrives` and `spaces`. Two of these have fixed value sets. `corpora` is one of `user`, `drive`, `allDrives` or `domain`, and `spaces` is either `drive` or `appDataFolder`. Set `pageSize` to 100 at most and use `pageToken` to move through the remaining pages.